Kenji's bookkeeping app is getting an automated code reviewer. It needs a place to run, notes that last between runs, and a reusable summary format. He already knows the create requests and would prefer not to learn another configuration syntax.

`ant apply` (`ant` CLI 1.30.0 or later) reuses what he knows: a resource file holds the request body that would go to that kind's Claude API create endpoint. An environment is a YAML file in `environments/`, such as `environments/cloud.yaml`:

```yaml
name: review-env
config:
  type: cloud
  networking:
    type: limited
    allow_package_managers: true
```

A memory store is a YAML file in `memory_stores/`, such as `memory_stores/review-notes.yaml`:

```yaml
name: Review notes
description: Recurring issues and house-style decisions the reviewer has recorded between runs.
```

The skill differs. It is a directory with `SKILL.md` at its root, conventionally under `skills/` (for example `skills/pr-summary/SKILL.md`), and it is uploaded as one bundle.